**How much does prompt caching actually save on Claude Opus 5.5 agent runs? I'd guess it's a flat percentage whatever effort I choose.**

It was not flat: the saving grew with the effort setting. Anthropic re-priced the recorded token counts of its Claude Opus 5.5 SWE-bench Pro runs (478 problems) as if nothing were cached, with every input token at the input price and output tokens unchanged. It then divided that by the cost as a customer is metered.

| Effort | Uncached cost as a multiple of cached cost |
| --- | --- |
| `low` | 2.4 |
| `medium` (default) | 3.3 |
| `high` | 3.8 |
| `xhigh` | 5.4 |

The `xhigh` factor comes from a single run. In the cached pricing, each task's first request counts as a cache write.